A request for a 48-hour token lifetime cannot succeed in Claude Platform's Workload Identity Federation, because the ceiling is 24 hours, or `86400` seconds. The floor is 1 minute, written as `60`. Values beyond either bound are refused by Anthropic when the request is made. With nothing specified, the lifetime is `3600` seconds. The integer field that carries this duration is called `token_lifetime_seconds`.